**I've sat through plenty of vendor conferences where only the vendor speaks. Was the 2026 Code with Claude lineup all Anthropic staff?**

It was not announced that way. On March 18, 2026, Anthropic said the agenda for Code with Claude, its developer conference, included an expanded lineup of technical sessions and talks from two groups. One group was Anthropic engineers, and the other was developers at startups and enterprises shipping with Claude. The complete schedule had not been published at that point. Anthropic told readers to check back in early April for a preview of the full agenda, ahead of the first event in San Francisco on May 6, 2026.